You can try a Linked billing app (Claude Platform OAuth, beta) against your own organization, because the organization that owns the app is allowed as the linked one until the app is live. The person who links must be one of the app's named test users. Whichever organization they pick, yours or another, the role that they hold there must be Admin or Billing.